Async Python programs built on `AsyncAnthropic` have an async-safe way to hand a local file to the Claude Files API: pass a `pathlib.Path`, or any `PathLike` object, and let the SDK read it. Code that wants to state the name and media type explicitly can supply a tuple of filename, content and content type, and an already open binary file object works too. All three go in the `file` argument of `client.files.upload()` (Anthropic Python SDK 0.124.0 or later).

```python
from pathlib import Path

uploaded = client.files.upload(file=Path("notes.pdf"))
```